A credential of type `environment_variable` sits in a vault, the place where Claude Managed Agents (beta) stores secrets. It serves APIs and CLIs that are not MCP servers but still require a secret. The secret is substituted at egress, meaning as the request goes out. This type does not fit every setup. Self-hosted sandboxes, which run tools in your own infrastructure, are one such case, and the alternative there is a custom tool that keeps the secret on the host side.